**Q: If Ramp doesn't cap anyone's token spend, what does it do about costs?**

CTO Rahul Sengottuvelu said Ramp tries not to impose limits on how many tokens or dollars each individual spends, because it wants people to be able to access any level of intelligence without limits. In his Office Hours interview with Anthropic's Boris Cherny, he said Ramp has tried to do everything else in its power to make that access possible. He gave these examples: defaults, using batch and flex APIs, and using cheaper models for automations when they are not human controlled.

Sengottuvelu added that Ramp always expects to stay on the latest frontier, so it does not want features or people to overfit on a certain model's behavior.